Once a buyer wins a lot, an online auction assistant on Claude Mythos 5.2 swaps its bidding tool for a shipping-quote tool by editing the tool array, and the next request is rejected. Tool definitions are part of the prefix, the content each thinking block reasoned about, so changing `tools` invalidates the thinking already in the conversation. The prefix check then fails, which on Claude Mythos 5.2 means a 400 error by default.

The fix is to stop changing the `tools` parameter: build it once per conversation and send that copy every time. Then add or remove tools in a system message, an entry with `role: "system"` in `messages`. The same remedy covers code that rewords a tool mid-conversation and code that gains new tools when an MCP server connects.